`output_config.effort` controls thinking depth on Claude Opus 5.6, Claude Sonnet 5.6 and Claude Opus 5.5 in the Claude API. It defaults to `medium` on these three models, while Claude Opus 5 defaults to `high`. The Python call below raises effort above the default on Claude Opus 5.6.

```python
response = client.messages.create(
    model="claude-opus-5-6",
    max_tokens=16000,
    output_config={"effort": "high"},
    messages=[{"role": "user", "content": "What is 27 * 453?"}]
)
```